Retrieving, updating or deleting a memory requires passing its unique identifier, a string of the form `mem_...`. A change to the memory's path leaves that identifier untouched, so it continues to refer to the same memory. The Anthropic Terraform provider reports it as the read-only `id` attribute in the `items` list of the `anthropic_beta_memories` data source, which lists the memories of a store.